**Q: The settings warning from a Claude Code plugin command says `its "permissions" and 1 other value are not valid`. On another machine it said `it is not a JSON object`. How do I read these?**

The parenthesized text in the `does not load (...)` warning comes in two forms.

`its "<key>" is not valid` means the quoted setting holds a value Claude Code doesn't accept, so look up which values that setting takes. When more than one value fails, only the first setting is named and the rest are counted. In your case `permissions` is bad, plus one more value.

`it is not a JSON object` means the file's top level isn't a JSON object, for instance when the whole file is an array. With either error, Claude Code ignores the entire settings file until you fix it.